**`/bug` in Claude Code**

`/bug [report]`, also available under the alias `/share`, reports a bug or shares your Claude Code conversation. You choose how much session history to include and confirm on a consent screen before anything is sent. The destination depends on the connection. If you are signed in to Anthropic on a first-party connection, the report goes to Anthropic. On a third-party provider, or without Anthropic credentials, Claude Code writes it to a local archive under `~/.claude/feedback-bundles/`, which you forward yourself.